Whether the MCP tunnels command `setup init` (Claude Platform, research preview) makes a new tunnel or works with an existing one depends on the ID available to it. With no ID supplied, it creates a tunnel, but a re-run picks up any tunnel ID that the output destination already holds. To attach to a specific existing tunnel, supply its `tnl_...` ID through the `TUNNEL_ID` environment variable or the `--tunnel-id` flag.